**Can two Claude models share a prompt cache? I'm seeing `model_changed`.**

*Our router sometimes sends one turn to `claude-opus-5-6` and the next to `claude-sonnet-5-6`. The prompt text is identical, so I expected cache hits.*

Identical text isn't enough, because the prompt cache is per-model. In cache diagnostics, the Claude API feature that compares a request with the previous one, `model_changed` means the `model` value differs between the two requests.

A router like yours is one cause. An A/B test or a fallback that selects a different model has the same effect. To fix it, hold the model constant within a cached conversation: choose it when the conversation starts and send that same `model` value on each later turn.